An auction website's operator is about to return its listing agents to last Sunday's database. She can't remember whether anyone halted an agent or killed a sandbox during the week. The deployment is self-hosted Claude Managed Agents.

Her uncertainty decides the procedure. A database restore lifts agent pauses that were set after the backup, including pauses from risk detection. Unless she's sure that no agent was paused and no sandbox was force-stopped since the backup, she follows the procedure "Keep a pause through a database restore," which leads back to the ordinary restore steps.

A second security effect applies if the deployment uses workload authorization grants: a restore can remove their credentials. The auction site does use grants, so she reads the rollback rules for grants before starting anything.